**Q: How do I limit Claude to five web searches while Claude Opus 5.6 advises and my shell command tool stays available? Python.**

Put three entries in one list for the Messages API:

```python
tools = [
    {
        "type": "web_search_20250305",
        "name": "web_search",
        "max_uses": 5,
    },
    {
        "type": "advisor_20260301",
        "name": "advisor",
        "model": "claude-opus-5-6",
    },
    {
        "name": "run_bash",
        "description": "Run a bash command",
        "input_schema": {
            "type": "object",
            "properties": {"command": {"type": "string"}},
        },
    },
]
```

The `max_uses` value on the first entry caps searches at five. In the second, `model` names the advisor, the higher-intelligence model that your executor model consults for guidance. The third is a client-side tool that your code runs, described by its `input_schema`. The advisor tool is in beta, under the header `advisor-tool-2026-03-01`.